Removing a protected Anthropic resource, or making a change that replaces it, can't share an apply with the edit that unprotects it. The Anthropic Terraform provider needs protection switched off by itself first, and the destroy or replacement comes afterward. A replacement has one more step, which is switching protection on again and applying that. The argument that you toggle is `deletion_protection`: set it to `false` for the standalone apply at the start, and back to `true` after the replacement.